**I assumed the 4Ds were a checklist: do Delegation, then Description, then Discernment, then Diligence, and you're finished. Is that how the K-12 course teaches them?**

Not quite. In Claude Academy's AI Fluency for K-12 Educators course, those four competencies play out dynamically once you use them on actual work. The educator adjusts and corrects course along the way, as happens in real work. You might evaluate what the AI returned, find it thin, and go back to revise your prompt. The course expects this kind of movement. The debrief in its "Tying it all together" lesson specifically asks where you looped back or changed course while working through Delegation, Description, Discernment, and Diligence.